**A store directory stopped syncing after the agent tidied it**

*The agent cleared hidden files out of its memory folder. Since then nothing uploads, and the folder was left behind after the session. Self-hosted Claude Managed Agents. Cause?*

The cleanup probably removed `.anthropic-memory-store`. In self-hosted sandboxes (beta), every memory store directory contains this marker file, which ties the directory to its store, and it has to stay in place.

When the marker is missing or altered and the directory still holds files, the worker does two things differently. It doesn't sync the directory, and it doesn't remove the directory when it finishes with the session. The leftover folder matters later too, since the worker fails a work item if anything already exists at a store's mount path.